Getting from a file of claims to a dashboard, referral packets and xlsx spreadsheets takes three steps in Anthropic's tool for payer fraud screening. Fixed rules flag problems first, a language model then judges individual findings, and a last pass composes narratives and proposes new leads. These steps are named Detect, Adjudicate and Synthesize, they start from the claims stored in `corpus.duckdb`, and together they form the pipeline of the fraud-detection skill in the Claude for Healthcare plugin.